Faced with a screen of compiler errors the evening before a demo, a freelancer wants a short list to work through instead of chasing each message separately. Her app uses the Zoom Windows SDK.

The Zoom plugin in Anthropic's knowledge-work-plugins repository offers a troubleshooting checklist for these builds. It asks whether `<windows.h>` is the first include, whether `<cstdint>` follows it in all headers, and whether `<cstdint>` comes before any SDK header. Next it asks whether `meeting_audio_interface.h` is included before `meeting_participants_ctrl_interface.h`, and whether `zoom_sdk_raw_data_def.h` is included for raw data delegates. The remaining questions concern her classes and settings: whether all pure virtual methods (those marked `= 0` in the SDK header) are implemented, whether `WIN32` is defined, whether method signatures match the SDK interface exactly including `const`, and whether methods guarded by `#if defined(WIN32)` are handled correctly.